The Malwarebytes plugin for Claude works in two directions. Besides checking links, emails, phone numbers and domains against Malwarebytes threat intelligence, it lets users send suspicious indicators back to Malwarebytes. Its Claude marketplace listing gives the reason for this reporting as helping to protect others. Among the plugin's tools is one named `reputation-report`.